**Our integration test for Claude Managed Agents is flaky. It waits for the session to go idle, lists the files in Java, and asserts that the agent's report is there. Sometimes it isn't. Did the agent skip writing it?**

Not necessarily. Timing alone can explain it. After a Managed Agents session goes idle, its output files can take a few seconds to show up in `client.beta().files().list(...)`, so a listing made at that instant may be missing some of them.

```java
var page = client.beta().files().list(FileListParams.builder()
    .scopeId(session.id())
    .addBeta("managed-agents-2026-04-01")
    .build());
```

Don't assert on the first result. Let a few seconds pass, or repeat this call from the Anthropic Java SDK, before the test concludes that the report is absent.